**The Status tab of `/status` in a Claude Code gateway rollout**

`/status` in Claude Code has a **Status** tab that shows whether LLM gateway configuration reached a developer machine. A base URL line, such as `Anthropic base URL`, displays the gateway address. When the configuration was distributed through managed settings, the `Setting sources` line also includes managed settings. A **Status** tab with no base URL line at all means the configuration never arrived on that machine.